**commerce-prompt-caching** is a skill in commerce-builder, the Claude Code plugin in Anthropic's GitHub repository anthropics/commerce-agents. It describes how the reference shopping and merchant agents assemble requests so that the prompt cache keeps hitting. Its topics are the split between static system text and per-request context, the fixed tool list, the rolling conversation breakpoint, which config fields are prompt bytes, and verification. The skill is meant to load when someone writes or reviews a commerce agent's prompt assembly, when cache reads are zero, or when the latency or cost of a turn is the question.